To label a support ticket accurately, a model can be shown the ticket itself, descriptions of the possible categories, and similar tickets that already carry labels. Careful crafting of such a prompt guides a large language model toward accurate and contextually relevant classifications. In the Claude Cookbook guide "Classification with Claude", published May 19, 2024 and using `claude-haiku-5-5`, these three inputs are called the user query, the class definitions, and relevant examples from the vector database, and together they make up the prompt template.